"The gap between the second card and the button under it, not the first card" is the kind of sentence Tomás keeps typing. He is a freelance web developer who sends screen captures to Claude in the Code part of Claude Desktop. When words fail, he opens a separate image editor, circles the problem, saves a copy and attaches that.

The image editor is unnecessary from Claude Desktop v1.24012.0 (2026-07-21), which added screenshot annotation in the Code composer, the box where a message is written. It works on a staged image, meaning one that is attached but not yet sent:

1. Click the staged image.
2. Open the pencil.
3. Draw with the pen, shapes, text and colors.
4. Send the message.

Tomás can box the gap in red, label it "too wide" and send it.